**Runbook: offboarding a contractor from a Claude Console organization (Admin API, Python)**

Use this procedure when a contractor's access shrinks or ends. Run it in a shell where `ANTHROPIC_AUTH_TOKEN` holds an `org:admin` access token and `ANTHROPIC_API_KEY` is unset, because member changes in a Claude Console organization are sent with that token.

1. **Find the keys that act as this person.** Every API key that the Admin API returns has a `principal`, the identity behind the key. A personal key shows `{"type": "user_actor", "user_id": "user_..."}`, so look for the contractor's user ID there. Service account keys show `{"type": "service_account_actor", "service_account_id": "svac_..."}`, and workspace keys show `null`.

```python
import anthropic

client = anthropic.Anthropic()
for api_key in client.organization.api_keys.list(limit=10, status="active"):
    print(api_key.id, api_key.name, api_key.principal)
```

2. **Deactivate each matching key.** One update call can set the status and rename the key. The response carries `id`, `name` and `status` for confirmation.

```python
api_key = client.organization.api_keys.update(
    "apikey_01Rj2N8SVvo6BePZj99NhmiT", status="inactive", name="New Key Name"
)
```

3. **If only one project has ended, remove the person from that workspace.** The user ID comes first, and the workspace goes in the `workspace_id` keyword. Workspace member `update` has the same order, while `add` and `list` begin with the workspace ID.

```python
client.organization.workspaces.members.remove(
    "user_01WxYzAbCdEfGhJkMnPqRsTu", workspace_id="wrkspc_01JwQvzr7rXLA5AGx3HKfFUJ"
)
```

4. **If the whole engagement has ended, remove the person from the organization.**

```python
client.organization.users.remove("user_01WxYzAbCdEfGhJkMnPqRsTu")
```

When the person stays but needs a different organization role, call `client.organization.users.update("user_01WxYzAbCdEfGhJkMnPqRsTu", role="developer")` with the role that applies, in place of step 4.